**Why a client reads on after an error event**

With async tools enabled in Claude Managed Agents, tool calls come from scripts that the agent writes and Anthropic's servers run. An error in the session doesn't necessarily close those scripts, so a client that quit at that point would stop listening while they were still open. The better response is to record what went wrong and continue consuming events. The event in question has the type `session.error`, and a Python client finds the text to log at `event.error.message`.